A data analytics vendor shows its engineers a list of host access changes for Claude in Slack. Each line should say whether the change concerned a domain entry or a stored credential, and which one, but both kinds arrive under the same event names.

Claude Tag's `ccr_agent_proxy_rule_` events in the Activity Feed cover both: a proxy rule is either a domain entry or the hosts and paths that get a Bundle credential. The ID fields differ:

* For a domain entry, each rule event holds the entry's `id` in `rule_id` and leaves `injected_credential_id` unset.
* For a credential, `ccr_agent_proxy_rule_created` and `ccr_agent_proxy_rule_updated` hold the credential's `id` in `injected_credential_id`.
* For a credential deleted with the Claude Tag API, `ccr_agent_proxy_rule_deleted` holds its `id` in `cascade_trigger_credential_id`.

The Claude Tag API is in beta, for Claude Enterprise organizations only.